**What happens to issues when a Canopy sprint ends or is removed**

Unfinished issues go to the backlog or the next sprint when a sprint is completed, and every issue returns to the backlog when a sprint is deleted. Completion also triggers an automatic velocity calculation. Earlier in the cycle, dates are optional at creation, alongside a name and a goal, and the start date is set when the sprint is started and becomes active. These rules come from the sprint management part of the build plan for Canopy, the JIRA-like app specified in Anthropic's archived riv2025-long-horizon-coding-agent-demo repository.